Two situations keep a change unapplied at the end of a Claude API cost pass. In one, the user withheld approval for measurement runs. In the other, the lever trades intelligence for cost, as moving work to a cheaper model does, and an eval is still missing. Either way the reader receives the diff together with the savings expected from it and the quality cost that has been published for it. `/claude-api cost-optimize` hands such changes over as proposals.